**After a mail password change on a self-hosted Managed Agents server**

Say the password of the mail account changed, but a self-hosted Claude Managed Agents server still holds the old one. Update the password on the server, verify that `mail.username` is also correct, and restart. A wrong username or a wrong password is what to fix whenever the server log, or the `check-mail` command, returns the text `the server answered 535`.